**I finished five revisions of my Agent Skill's description. I ship the last one, obviously?**

Not automatically. Choose the iteration with the highest validation pass rate, which is the fraction of queries in your validation set that passed. The validation set is the group of eval queries you held back and never used to guide revisions.

The final version is not always the best, because later iterations can overfit to the train set, the queries whose failures drove your edits. An earlier draft may therefore score higher on validation than the ones that came after it. If round three passed more validation queries than round five, round three is the description to keep.